`client.get`, `client.post`, and the other HTTP verb methods on the Anthropic Python SDK client make requests to undocumented endpoints. These calls respect the options configured on the client, retries among them. In this example, `/foo` is a placeholder path, and `cast_to=httpx2.Response` yields a response whose JSON is read with `.json()`.

```python
import httpx2
from anthropic import Anthropic

client = Anthropic()

response = client.post(
    "/foo",
    cast_to=httpx2.Response,
    body={"my_param": True},
)

print(response.json())
```